A computer without `git` can still be used to provision an M5Stack Cardputer. The `/maker-setup` command reacts to a failing `git --version` by fetching the GitHub tarball using `curl` and `tar`, which ship with macOS, Linux and Windows 10+. A missing Python interpreter is different, since no script can run without one. Checking `python3 --version` / `python --version` and, on failure, installing Python through the host's native package manager is a duty assigned to Claude before any script runs. These rules come from the m5-onboard skill in Anthropic's cwc-makers plugin.